Election season brings a print shop a six-week rush, with a temporary Slack channel where Claude uses the job-quoting tools. The setup script throws away the API response, and the developer wonders what the cleanup will need.

Attaching a Claude Tag Bundle (a named set of access) returns the Bundle target, which represents that attachment. For a channel, it looks like this:

```json
{
  "type": "slack_channel",
  "id": "btgt_011CZkZpBv9yQd6wKhAr8MnU1CZkZwPd5fSj8tMxUr3ZcH",
  "slack_channel_id": "slch_011CZkZmRt4vNq8sHbYw2KdX",
  "created_at": "2026-10-19T16:21:44Z"
}
```

The script should save the `id`, which starts with `btgt_`. Detaching later takes both that ID and the Bundle's `capp_` ID, as in this Python call:

```python
import anthropic

client = anthropic.Anthropic()

client.beta.organization.claude_tag.bundles.targets.delete(
    "btgt_011CZkZpBv9yQd6wKhAr8MnU1CZkZwPd5fSj8tMxUr3ZcH",
    bundle_id="capp_011CZkZjLP1cWxj5EtMmdgbq",
)
```

Detaching removes only that attachment, and access through another one, such as the workspace's, remains. The Claude Tag API is in beta, for Claude Enterprise organizations only.